To save tokens, a recipe planning assistant deletes pasted ingredient lists from older user turns before each request. Its Claude API calls use adaptive thinking with `prefix_mismatch_behavior` set to `"error"`, and they begin failing with a 400 error. The conversation is short and has never gone through compaction, the API's summarizing of long context.

The cause fits prefix checks on thinking blocks. In Anthropic's November 2026 Messages API test on Claude Opus 5.5 and Claude Fable 5.2, with that same setting and no compaction, three edits each got the 400 error: adding a tool to `tools`, rewording the system prompt, and removing a text block from an earlier user turn. One such conversation per model was counted. While sending thinking blocks back under `"error"`, the assistant should leave earlier turns, tools, and the system prompt intact.